**Q: I haven't settled on endpoints or a sample size yet. My understanding is that the initialization step of Anthropic's clinical-trial-protocol skill leaves those for later. Do I have that right?**

You do. The Clinical Trial Initialization Skill in anthropics/healthcare tells Claude not to ask for information that later steps will gather, and it names specific endpoints and sample sizes as examples. Clarifying questions at this stage are kept to a maximum of 3-5 focused ones, and they address the what and how of the intervention, the device or drug being studied, rather than detailed study design. Claude is also told to ask only when a question is needed for protocol clarity and to skip any question whose answer can reasonably be inferred.